**Q: What does fto-triage ask me up front, and does it search patents itself?**

The fto-triage skill, the freedom-to-operate triage in the ip-legal plugin of Anthropic's claude-for-legal repository, starts with an intake covering five things: the product or process, technical detail, jurisdictions, known patents and timing. Whether it searches depends on your setup. If a connector is available, either Solve Intelligence Patents or another patent-research MCP (Model Context Protocol) connector, the skill has Claude run a preliminary patent search. Without one, Claude is told to say so in the output and to proceed with the patents that you have supplied. In both cases the result remains a first look, not a freedom-to-operate opinion.